**Do I really have to replay all of a subagent's events and tally things up myself to find out its usage?**

No, the thread object already carries it. In a multiagent session on Claude Managed Agents (beta), a thread is the event stream kept per subagent, and GetThread retrieves one:

```
GET /v1/sessions/{session_id}/threads/{thread_id}
```

The result includes `usage`, `stats` and `status` for that thread. Two more fields give context: `parent_thread_id`, and `agent`, which is a snapshot of the agent. To compare usage across subagents, get the thread IDs from the paginated `GET /v1/sessions/{session_id}/threads` list and call GetThread for each. The SDK methods are `client.beta.sessions.threads.retrieve` in Python and TypeScript and `client.Beta.Sessions.Threads.Get` in Go.